**Briefing: how commands start in Anthropic's Small Business plugin**

*What exists.* Anthropic's Small Business plugin has eleven command folders: `/report-pack`, `/pay-the-bills`, `/restock`, `/grow-pipeline`, `/marketing-monday`, `/reactivate`, `/plan-payroll`, `/close-month`, `/tax-prep`, `/monday-brief` and `/call-list`. A twelfth flow has no folder of its own. It is the scheduled inquiry chain inside the `speed-to-lead` skill, and its gate matches that skill's (HubSpot + Gmail).

*The rule.* A gate is the set of connectors, meaning linked outside tools, that must be in place for something to start. A command chains skills together and inherits their requirements. The lead skill's requirement settles whether the command can start, and the optional legs degrade skill by skill.

*Commands with light gates.* `/monday-brief` needs no connector and degrades gracefully. `/report-pack` starts from any one data connector or from a CSV. `/restock` accepts Shopify, Square or a CSV.

*Commands gated on a ledger.* In the plugin's connector map, a ledger is any of MYOB, NetSuite, QuickBooks, Xero or Zoho Books. Four commands need one:

- `/close-month` needs the ledger and nothing else.
- `/pay-the-bills` needs Mail as well, which is Gmail or Microsoft 365.
- `/plan-payroll` uses Gusto or QuickBooks Payroll for its timesheet leg.
- `/tax-prep` starts with the ledger, but its tax math runs only for a US business.

An owner who has connected Xero and no mail account therefore meets the gate for `/close-month` and falls short of the gate for `/pay-the-bills`.